Noor maintains developer tooling and has been opening each Claude Code add-on's folder to see what it brings along: scripts that fire on events, connections to outside tools, extra commands. With dozens in use, that is too slow.

The `claude_code.plugin_loaded` OpenTelemetry event, which Claude Code logs per enabled plugin at session start, summarizes each plugin's contents:

- `has_hooks`: whether it contributes hooks, through hook configuration or as a mod
- `has_mcp`: whether it contributes MCP (Model Context Protocol) servers
- `skill_path_count`, `command_path_count`, `agent_path_count`: how many skill, command and agent directories it declares

The three counts measure declared directories, not individual skills, commands or agents. One more attribute, `host_owned_mcp`, is `true` when the SDK host manages the plugin's MCP connections and Claude Code skipped reading the plugin's MCP server configuration. It is `false` otherwise.